Ingrid signs in to the organization admin portal of Claude for government for her fisheries agency and sees a notice she doesn't recognize. It begins **Anthropic has provided default seat tiers**, and she wonders whether she has to accept what was configured.

She doesn't. A seat tier bundles which Claude models a user may access and how much the user may spend in a given period. The banner means that Anthropic has set up a self-managed seat tier for her organization to review. Unlike an Anthropic-managed tier, where what the tier allows can't be changed, this one can be adjusted. As the organization owner, Ingrid clicks **Review seat tiers** and then has two choices. She can adjust the tier in the **Edit** form and click **Save**, or she can click **Keep these values** if the setup already suits her staff.